How gitignored files such as `.env` reach a new Claude Code worktree depends on what creates the worktree. If a `WorktreeCreate` hook has replaced the default git logic, the hook script has to do the copying itself. If Claude Code makes the worktree with git, one mechanism serves desktop app parallel sessions, subagent worktrees and `--worktree` sessions alike, and that mechanism is the `.worktreeinclude` file in the project root.